Lucía leads a platform team and is planning the next two quarters. One backlog item says that developers behind the company's LLM gateway see auto mode warnings in Claude Code. An engineer has been changing settings while leaving the same terminal session open, and nobody has given the item a due date.

Both habits need to change. When debugging auto mode's server-side checks behind a gateway, restart Claude Code after each change and check again, which means rereading the **Auto mode server** row in `/status` before the first prompt and after a reply. The work also has a deadline. Claude Code's own classifier requests end on February 16, 2027, so the problems that the testing uncovers should be fixed before that date. Lucía schedules the gateway work ahead of it.